**Q: Our service still runs `claude-sonnet-4-6`. I assume an agent that thinks between tool calls needs a Claude 5 model?**

It doesn't. `claude-sonnet-4-6` is among the supported models for Anthropic's tutorial "Build an agent that thinks across tool calls," although the Python sample code uses `claude-opus-5-6`. The full list, by family:

- **Sonnet:** `claude-sonnet-5-6`, `claude-sonnet-5-5`, `claude-sonnet-5`, `claude-sonnet-4-6`
- **Opus:** `claude-opus-5-6`, `claude-opus-5-5`, `claude-opus-5`, `claude-opus-4-8`, `claude-opus-4-7`, `claude-opus-4-6`, `claude-opus-4-5-20251101`
- **Haiku:** `claude-haiku-5-5`, `claude-haiku-4-5-20251001`
- **Fable:** `claude-fable-5-2`, `claude-fable-5-1`, `claude-fable-5`
- **Mythos:** `claude-mythos-5-2`, `claude-mythos-5-1`, `claude-mythos-5`, `claude-mythos-preview`

That makes 20 models, and six of them have 4-series IDs.